A hobbyist's pub-quiz generator, built on the Claude API, feels sluggish when it writes a round of questions. The developer asks `/claude-api latency-optimize` for help without mentioning timeouts, occasional very slow rounds or a number of seconds to hit.

With none of those on the table, the default measure is the typical wait: the median, also called p50, where half of the requests are faster and half slower. No target is set either, so the aim is simply a shorter median wait. Both defaults are stated as assumptions that the developer can correct.

They hold only while the developer hasn't spoken of slow outliers, a deadline or a target. Saying that one round in ten drags on would point to p90, the slowest 1 in 10. Saying that a round must be ready within five seconds would supply a numeric target.